At a comic-book marketplace, the gateway logs a hash describing how each client opens its encrypted connection. A developer sees the same hash on every tool call from Claude and proposes admitting requests that carry it.

The hash is a TLS fingerprint, such as JA3 or JA4, and it shouldn't be used to identify requests from Anthropic. A software update on Anthropic's side can change the fingerprint at any time, and the gateway would then turn away valid calls.

The source address is steadier. Anthropic sends requests to customer systems from fixed outbound IPv4 ranges, `160.79.104.0/21` and `153.61.208.0/20`, which don't change without notice, although some traffic uses other addresses. The address proves only so much: all Anthropic customers share these ranges, so it shows that a request came through Anthropic and not which customer sent it. The marketplace needs additional access control beyond the address check.